**The most serious report-builder failure**

The gotchas file of the report-builder skill in Anthropic's Small Business plugin singles out one mistake as "the most serious failure in the skill": filling in a plausible number for a missing one. Owners act on reports and forward them, so an invented figure that looks reasonable can survive several hands before anyone catches it. The file's bad example came from nowhere, written after payroll accounts didn't return:

```
Labor — approximately 30% of revenue
```